Parcel is a plugin listed in the Claude marketplace, and its purpose is to help a person organize a job search. Simon Ho made it. On its marketplace listing, Parcel carries the label "Anthropic verified", and the description opens with the line "Organize your job search."